**Q: Why does `uv sync` fail on tau2-bench over a package from an optional extra that I never asked to install?**

The cause is how `uv` resolves dependencies. As the τ-bench setup guide in Anthropic's "Picking the Right Model" workshop explains, `uv` builds a universal lock, meaning one resolution that covers the full `requires-python` range and all optional extras. A single broken dependency anywhere in `pyproject.toml` is therefore enough to break `uv sync`, even when it sits in an extra you would never install.

The guide calls plain pip much more forgiving and recommends it as the fallback if the `uv` problems turn hairy. From inside the cloned repo:

```bash
python3 -m venv .venv
source .venv/bin/activate
pip install -e .
```